**Network egress under the `cma-sandboxes` Helm chart**

Claude Managed Agents, in beta on the Claude API and Claude Platform on AWS, can run each session in a sandbox that you host. On Kubernetes, Anthropic's `cma-sandboxes` Helm chart gives every session its own pod, and the chart's network policies decide where that pod can connect. Outbound traffic of this kind is called egress.

With the default settings, the public IPv4 internet is open to the sandbox. Three kinds of destination are closed: private address ranges, the cloud metadata server, and whatever you list in `egress.clusterCIDRs`. The open part matters because an agent that has been prompt-injected can send the content it reads to any address within its sandbox's reach.

A narrower mode exists for one kind of cluster. On Google Kubernetes Engine (GKE) with Dataplane V2, setting `egress.mode` to `fqdnGke` confines connections to port 443 on the hosts named in `egress.fqdnGke.hosts`. GKE clusters without Dataplane V2, and all other clusters, have the default mode and no alternative.

The two modes work on different principles. The default allows broadly and blocks a list of ranges. The `fqdnGke` mode has no such list: if a listed host's name resolves to an address, that address is allowed, whatever it is. For this reason, a host belongs on the list only when you trust its DNS. DNS lookups also remain a way for a sandbox in this mode to carry data out.

One limit applies on every cluster. The ports that the cluster's own nodes listen on fall outside the network policies, so isolating the nodes is your responsibility.